How should the history look once a deferred server tool, such as web search, has finally run in the Claude Messages API? Store three distinct entries in `messages`: the response that requested the tools, then your message with the client tools' results, then the response that followed. The last one continues the same unfinished turn, because the API attached your results and ran the waiting tool. For a server tool Claude called directly, its first block is that tool's result. This sequence follows a mixed `tool_use` response.